Claude Viewer (`roles/claude.viewer`) holds only `get` and `list` permissions on workspace resources, but read-only does not mean limited to metadata. On Claude Models on Google Cloud (Anthropic managed), one of those Google Cloud IAM permissions is `sessions.get`. Through it, anyone with the role can read the complete event history of every session. The same permission lets them open a session's event stream, look at its resources and read its threads.